# A mentoring conversation: routing between Claude Fable 5.2 and Claude Fable 5.1

*A new engineer inherits a service that builds its own Messages API `messages` array and can fall back to an older model.*

**If the router moves a conversation from Claude Fable 5.2 to Claude Fable 5.1, does the request break?**

It doesn't. Claude Fable 5.1 can't read Claude Fable 5.2's thinking blocks, so the API drops them and the request succeeds. Expect Claude Fable 5.1 to continue without that reasoning.

**Our Mythos deployment too?**

Same pattern. Going from `claude-mythos-5-1` to `claude-mythos-5-2` keeps earlier reasoning, because the newer model reads the older one's blocks. Going back, Claude Mythos 5.1 can't read Claude Mythos 5.2's blocks. They're dropped, with no failure.

**I noticed empty `thinking` blocks in storage. Can I trim them?**

Leave them. With Claude Fable 5.2, pass each `thinking` block back unchanged on every turn, empty or not.

**What about replaying stored conversations from a different account?**

Use the account that produced the conversation, or one linked to it. The API drops Claude Fable 5.2 thinking blocks that another account produced.

**How do I learn whether our own code edits history?**

Since we assemble `messages` ourselves, run a test session. Send this header:

```text
anthropic-beta: thinking-binding-controls-2026-08-01
```

Set `thinking.block_binding.prefix_mismatch_behavior` to `"drop_block"`, and log `input_transformations`. Each `prefix_binding_mismatch` entry marks a problem to fix: a change to `system`, `tools` or earlier messages that invalidated the thinking after it.

**Will router switches show up in that log as the same thing?**

No. With that beta header, a block dropped because the new model can't read it is listed with `reason: "model_binding_mismatch"`.